# Choosing a value for `skills` in the Claude Agent SDK

Skills are `SKILL.md` files that the Claude Agent SDK discovers on disk. The `skills` option on `query()`, available in TypeScript and Python, sets which of them Claude can invoke in the main conversation.

| You want | Do this |
|---|---|
| The same behavior as the CLI, with discovered skills enabled | Omit `skills` |
| Claude to have every discovered skill | Pass `"all"` |
| Claude to have only certain skills | Pass a list of exact names |
| Claude to invoke no skills | Pass `[]` |
| To run a skill that your list leaves out | Send `/<name>` in a prompt |

**Choosing everything.** Use the value `"all"`. Wildcards are not an alternative: neither a bare `*` nor a `:*` suffix, as in `docs:*`, is accepted as a list entry.

```python
from claude_agent_sdk import ClaudeAgentOptions

every_skill = ClaudeAgentOptions(skills="all")
two_skills = ClaudeAgentOptions(skills=["pdf", "docx"])
```

**Choosing a subset.** A list has to name each skill that Claude should reach. When a discovered skill sits unused, start by confirming that its name is present. Besides wildcards, `query()` refuses a list containing an empty name, a name with leading or trailing whitespace, or a name with parentheses, commas or control characters. That validation exists from TypeScript Agent SDK 0.3.221 and Python Agent SDK 0.2.129 onward.

**Choosing direct dispatch.** The list governs the skills that Claude selects on its own. Sending `/<name>` yourself runs a skill whether or not it is listed, so with `two_skills` above, the prompt `/security-check` still dispatches a discovered `security-check` skill.